The inbox-manager skill in Anthropic's Small Business plugin keeps scheduling email for itself rather than handing it to another skill. Meeting requests, calendar back-and-forth, and agendas for something already booked all stay with it. The skill drafts the scheduling reply according to its `reply_drafting.md` reference and names any calendar conflict. It tells Claude never to book, accept, or decline anything, and to say that the reply is drafted and waiting.